**Why do MCP skill files carry a `size` when there's already a hash?**

`size` is useful before any download happens. In the Model Context Protocol (MCP) Skills Extension proposal (SEP-2640, Final status, created 2026-04-23), each item in a skill's `resources` array MUST include `size`, the length in bytes of the file's raw content. These are the same bytes that the SHA-256 `digest` covers.

From the entry alone, a host can enforce limits and decide whether a file is worth retrieving. After a read, it can spot truncated or padded content before hashing. A read whose byte length differs from `size` is a verification failure equivalent to a digest mismatch, whether or not the host computes the digest, and hosts MUST NOT use unverified content.